# Troubleshooting: "Update required" in Cowork under the HIPAA configuration

**Symptom.** A member of a Claude Enterprise organization with the HIPAA configuration is using Cowork in Claude Desktop and sees an **Update required** dialog. The text of the dialog names Code, even though the member is in Cowork.

**Cause.** The installed Claude Desktop is older than the minimum version. The HIPAA configuration requires v2.19675.0 or later, and Anthropic's servers reject requests from older versions in these organizations. Anthropic raises the minimum over time, so a version that was accepted earlier can later fall below it. The mention of Code is expected, because the same dialog appears in Cowork too.

**Resolution.** What to do depends on whether automatic updates are on.

| Situation | What the dialog offers | Fix |
| :- | :- | :- |
| Automatic updates are on | An **Update now** button | The member selects **Update now** |
| The administrator turned off automatic updates with the `disableAutoUpdates` key | A message to ask the administrator | The administrator deploys the new version with the device management tool |
| Automatic updates are off, the newer version is on the device, and the computer runs macOS or runs Windows with Claude Desktop installed from the `.msix` package | An **Update now** button in place of the message | The member selects **Update now** |

**Prevention.** An administrator who has turned off automatic updates with `disableAutoUpdates` has to deploy each new version of Claude Desktop with the device management tool.